**The `directory_connector` object**

`directory_connector` is a nested object in the response of the Admin API's Approve Connector Request endpoint. It describes the directory connector that the organization's members asked for, using the fields `id`, `description`, `directory_url`, `name`, `url` and `type`, whose value is `"directory_connector"`. The endpoint belongs to the beta Connectors API for Claude Enterprise organizations, which Claude Console organizations and organizations with HIPAA readiness enabled cannot use. With placeholder values, the object looks like this:

```json
"directory_connector": {
  "id": "id",
  "description": "description",
  "directory_url": "directory_url",
  "name": "name",
  "type": "directory_connector",
  "url": "url"
}
```